**Q: I'm still learning fixed income. How does the LSEG plugin's `/macro-rates` command take inflation out of the yields?**

It does this in the real rate decomposition step. The `/macro-rates` command in the LSEG Financial Analytics Plugin tells Claude to call the `inflation_curve` tool for the currency, first to search and then to calculate. Claude is then to compute the real rate at key tenors, or maturities, by subtracting breakeven inflation from the nominal yield:

```
real rate = nominal minus breakeven
```

Nominal here means the yield before any inflation adjustment. The step closes with a judgment, since the command also asks Claude to assess whether real rates are accommodative or restrictive.